**Meaning "no" with a status code hands the decision elsewhere**

A server author might reject a prompt by sending an HTTP error, but Inference hooks, a Claude Enterprise-only feature, don't read that as a denial. The AI security server's intent is lost, and the organization's failure handling setting takes over the decision. The same happens when the verdict can't be parsed or when `action` carries some third value. A real denial is HTTP 200 with `{"action": "deny"}`. The non-200, unparseable and unrecognized-action replies all fall under one name: webhook failure.